An operations manager at a wealth management practice has been told to get the advisors' new AI tooling running before Monday's client reviews. The firm already holds a Claude Enterprise license, and he only needs to know where to click.

What he is installing is the Claude for Financial Advisors plugin, which bundles advisor skills and connectors into a single install. For a firm with an Enterprise license, Anthropic gives these steps:

1. Open Cowork.
2. Find "Claude for Financial Advisors" in the plugin browser.
3. Install it.
4. Follow the guided setup to connect the firm's tools.

The plugin can also be installed from the marketplace. Guided setup is where advisors choose which of the plugin's partners to connect: BlackRock, Charles Schwab, Addepar, Envestnet, iCapital, Orion, Wealthbox, Wealth.com and Zocks.